**Q: My teammate says more effort is strictly better on Claude Fable 5 if you can afford it. I have a feeling it's more complicated. Who's right?**

You are. Effort, the control that balances intelligence against latency and cost, brings real gains at higher settings on Claude Fable 5: often excellent verification behavior, sophisticated reasoning and the most rigorous output. Your teammate is right about that half. The other half shows up on routine work, where the model at higher effort can gather more context and deliberate longer than the task needs. It can also tidy or refactor code that nobody asked it to touch. You can respond by using `medium` or `low` for routine jobs, or by staying at higher effort and adding a prompt instruction that forbids features, refactors and abstractions beyond the task.